**Why auto mode classifier requests still carry the attribution block**

You may turn off Claude Code's system prompt attribution block, which holds the client name, version and a conversation fingerprint, and still see it on the classifier requests that auto mode sends. That happens when the active credential is neither an Anthropic profile nor a federation credential, and the traffic also goes to `api.anthropic.com` with no third-party provider chosen and `ANTHROPIC_BASE_URL` either unset or pointing at that host. With both conditions met, Claude Code retains the block on those requests despite `CLAUDE_CODE_ATTRIBUTION_HEADER=0`.